An overnight code migration tool runs on Claude Managed Agents, which is in beta on the Claude API and Claude Platform on AWS. It marks a job done whenever the session goes quiet with `"end_turn"`, yet some "done" jobs were actually declined.

A refusal ends the turn, and the session's stream emits a `session.status_idle` event. Either of two fields on that event can reveal it. `stop_reason.type` can read `"end_turn"` on a refused turn, and `stop_details` can be `null` on one, so neither check is enough alone. The turn counts as refused when either field equals `"refusal"`.

In Python, given the parsed idle event as a dictionary:

```python
def refused(event):
    details = event.get("stop_details") or {}
    return (
        event["stop_reason"]["type"] == "refusal"
        or details.get("type") == "refusal"
    )
```

The `or {}` handles the `null` case, which is also the value on every turn that wasn't refused.